**My manager wants numbers before approving the move to adaptive thinking on Claude Sonnet 4.6. Does the API even report how much the model thought?**

It does, in the response field `usage.output_tokens_details.thinking_tokens`. That's one of three things to bring to your manager; the other two are answer quality and latency.

Take a sample of real Claude API requests, run them with adaptive thinking (`thinking.type` of `"adaptive"`, depth from `output_config.effort`), and compare all three measures with your earlier results from extended thinking, the `budget_tokens` mode. Do this before you move any traffic. While reviewing the sample, look at `stop_reason` as well. Responses that end with `max_tokens` call for a higher `max_tokens` or a lower effort level.